**`client.beta.messages.create` with `prefix_mismatch_behavior` in Python**

In the Python SDK, `client.beta.messages.create` takes the beta setting `prefix_mismatch_behavior` inside `thinking`, under `block_binding`. With `"drop_block"`, the Claude API drops thinking blocks that fail the prefix check (the test that content before a block is unchanged) and completes the request.

```python
client = anthropic.Anthropic()

response = client.beta.messages.create(
    model="claude-opus-5-6",
    max_tokens=16000,
    thinking={
        "type": "adaptive",
        "block_binding": {"prefix_mismatch_behavior": "drop_block"},
    },
    messages=[
        {
            "role": "user",
            "content": "What is the greatest common divisor of 1071 and 462?",
        }
    ],
    betas=["thinking-binding-controls-2026-08-01"],
)

print(f"Input transformations: {len(response.input_transformations or [])}")
```

This Claude Opus 5.6 request is a first turn, with no thinking to send back, so `input_transformations` comes back empty.